Before approving a new tool for his department, a chief legal officer at a logistics firm asks a blunt question: could it email our law firms on its own, before any of us has read the message?

For the `/oc-status` skill in the litigation-legal plugin of Anthropic's claude-for-legal repository, the answer is no. The skill lists sending among the things it does not do: "Drafts only. Counsel reviews and sends."

What it produces is a markdown file per matter containing a status-request email to outside counsel. When the Gmail draft-creation MCP integration is authenticated, it also creates a Gmail draft per matter, which sits in the Drafts folder. The skill's closing note on each markdown draft gives a reason for review: even routine check-ins can surface theory, strategy, or concessions the sender didn't mean to put in writing.